After an hour of reading through exporter and tracer provider setup code, a developer on a museum audio-guide tool still cannot find the right place for one setting. The Go program has Claude draft exhibit scripts, and the task is to choose how the traces of those calls handle content.

That setting belongs to the Claude client. The Anthropic Go SDK calls it the OpenTelemetry traces content mode, and it is a client option named `option.WithOpenTelemetryTracesContentMode(...)`. The option takes a mode value, such as `option.OpenTelemetryContentModeContent`, and is passed to `anthropic.NewClient`:

```go
client := anthropic.NewClient(
    option.WithTracerProvider(provider),
    option.WithOpenTelemetryTracesContentMode(option.OpenTelemetryContentModeContent),
)
```

In this example it sits beside `option.WithTracerProvider(provider)`, which gives the client the app's OpenTelemetry tracer provider. The two names differ slightly: the option contains the word `Traces`, while the mode value does not.